**Q: In the CopilotKit finance assistant quickstart, the system prompt is somewhere in the server code, right?**

No, it is in a Markdown file. The `ant` CLI's `ant apply` command creates two persistent resources from files. The agent comes from `agents/financial-assistant.md`, where the frontmatter holds the configuration and the prose below it is the system prompt. The agent's container comes from `environments/financial-assistant.yaml`. Both are created by the one-time setup command of this Claude Managed Agents quickstart:

```sh
ant apply agents environments
```

To read or change how the finance assistant is instructed, open `agents/financial-assistant.md`.